**Running two Claude Code skills on the same input**

To apply two skills to one piece of input, such as issue number `123`, type both commands ahead of it at Claude Code's terminal prompt:

```text
/write-tests /fix-issue 123
```

Both skills load, and `$ARGUMENTS`, the placeholder for text passed to a skill, becomes `123` in each. Sent through `claude -p` or the Agent SDK, that line behaves differently: only `/write-tests` loads, and `/fix-issue 123` becomes its argument text. The terminal-only behavior is called stacking skills in one message.